Several laboratory staff have offered to enroll in a trial that their own employer is running, and the protocol writer is unsure whether they need special treatment. According to the NIH/FDA protocol template in Anthropic's Clinical Trial Protocol skill (anthropics/healthcare repository), employee volunteers are among the vulnerable participants. The template's list, which is not exhaustive, also names pregnant women, those who lack consent capacity (including the mentally ill), prisoners, cognitively impaired participants and children. If appropriate, Section 5.5, "Strategies for Recruitment and Retention," should include a justification for including vulnerable participants and for the recruitment strategy, along with safeguards for protecting them. The template also tells writers to refer to OHRP guidelines when choosing the study population. She drafts the justification and safeguards accordingly, knowing that protocols the skill generates are preliminary and are not official FDA or IRB approval.